Implementations of `JsonValue.Visitor`, the Anthropic Java SDK type that handles a `JsonValue` according to its JSON type, can be partial. Any method you skip delegates to `visitDefault`.

```java
String result = jsonValue.accept(new JsonValue.Visitor<>() {
    @Override
    public String visitBoolean(boolean value) {
        return "It's a boolean!";
    }
});
```

The visitor above works when the `JsonValue` named `jsonValue` holds a boolean. For a string, an object or any other type, the call lands in `visitDefault`, and that method throws by default. Overriding `visitDefault` is what lets the remaining types be handled without an exception.